One Claude Managed Agents agent can have both built-in tools and the tools of an MCP server, with a default permission policy configured on the built-in set. In the Anthropic Java SDK's beta classes, the policy is placed in `BetaManagedAgentsAgentToolsetDefaultConfigParams`, which is passed to `.defaultConfig(...)` on `BetaManagedAgentsAgentToolset20260401Params.builder()`.

```java
var builtIn = BetaManagedAgentsAgentToolset20260401Params.builder()
    .defaultConfig(BetaManagedAgentsAgentToolsetDefaultConfigParams.builder()
        .permissionPolicy(BetaManagedAgentsAutoPolicy.builder().build())
        .build())
    .addConfig(BetaManagedAgentsWebFetchToolConfigParams.builder().enabled(false).build())
    .addConfig(BetaManagedAgentsWebSearchToolConfigParams.builder().enabled(false).build())
    .build();
var mcp = BetaManagedAgentsMcpToolsetParams.builder().mcpServerName("github").build();
```

Both objects are then added with `.addTool(...)` to an `AgentCreateParams.builder()` that declares the `github` server through `.addMcpServer(...)`.